**My Claude Code to-do checklist stays empty even on long multi-step jobs. Is something switched off?**

Possibly. Claude Code's task list, the checklist where Claude tracks pending, in-progress, and complete items, gets filled only when the session has the task-tracking tools. Some sessions don't have those tools by default, and in those sessions the list stays empty.

To enable the tools, set the environment variable `CLAUDE_CODE_ENABLE_TODO_TOOLS=1` when you start Claude Code:

```
CLAUDE_CODE_ENABLE_TODO_TOOLS=1 claude
```

Once the session has the tools, `Ctrl+T` toggles the task list view. Keep in mind that the toggle still shows nothing until Claude has actually created some checklist items.